**Choosing the ID of a forked session**

Forking a Claude Code session with an ID of your own choosing became possible on December 19, 2025, in version 2.0.73. It took three flags together: either `--resume` or `--continue`, then `--fork-session` to make the fork, and `--session-id` to supply the custom ID. With placeholders for the session name and the new ID:

```bash
claude --resume <name> --fork-session --session-id <id>
```